Visitors to a botanical garden can ask a kiosk about the plants around them, and the answers come from Claude Models on Google Cloud (Anthropic managed). The kiosk network blocks outgoing traffic by default. Since Anthropic manages the models, the developer assumes that the kiosks connect straight to Anthropic and requests rules for `160.79.104.0/23` and `153.61.224.0/22`.

Those are Anthropic's inbound IP addresses, which networks connect to when reaching the Claude API, Claude Console and claude.ai. They don't apply to API requests on this platform. The kiosks' requests go first to Google Cloud's gateway, which forwards them to Anthropic:

```text
claude.googleapis.com
```

That hostname is the destination the kiosk network has to be able to reach. Garden staff who use Claude Console or claude.ai from a restricted network still need the inbound addresses.